Open redirects, rate limiting concerns, Denial of Service vulnerabilities, memory or CPU exhaustion, and generic input validation with no proven impact are treated as low-impact or prone to false positives by Anthropic's pull request security review action. Findings of these kinds are dropped automatically, with the aim of keeping attention on high-impact vulnerabilities. The action that applies this exclusion is the Claude Code Security Reviewer, published on GitHub as anthropics/claude-code-security-review.